**Exercise: Budgeting Requests for a Scheduled Compliance API Export**

**Setup.** A team exports the Compliance API Activity Feed every hour on stateless workers, and its loader tolerates replayed or overlapping time ranges. Those three traits (fixed schedule, stateless workers, tolerance for replay) are the conditions for choosing window polling over cursor-driven reads. The busiest hour holds 23,000 activities. Another team in a linked organization, using its own key, sends 450 requests per minute to other `/v1/compliance/*` endpoints.

**Question 1. What is the fewest number of requests that can drain the busiest hour?**

Five. The largest allowed `limit` is 5,000 per page, and four pages cover only 20,000 activities.

**Question 2. How does the worker get from the first page to the last?**

A response with `has_more: true` signals that the window might contain more than one page. The worker sends the response's `last_id` as `after_id` on the next request and stops once `has_more` is `false`. It passes the cursor along untouched, because cursor values are opaque strings that must not be parsed. Shrinking the time window is the other permitted response to `has_more: true`.

**Question 3. How much headroom does the export have?**

It has 150 requests per minute. The cap of 600 per minute belongs to the parent organization, so the other team's 450 requests count against it even though they use a different key, a different linked organization and different endpoints.

**Question 4. Would issuing a new key raise the ceiling?**

No. Every key draws on the same 600.

**Question 5. The other team begins retrieving session transcripts. What changes?**

Those calls also count toward the shared limit. Calls to the remote session endpoints face a second request budget as well, which the local session endpoints do not have.